Rosa runs a candle shop that sells online and at a weekend stall. She has been spending on ads and email for months and wants a straight answer: is any of it making the business grow?

The growth-pulse skill in Anthropic's Small Business plugin, published in the GitHub repository anthropics/knowledge-work-plugins, exists for this question. A skill here is a set of instructions that Claude follows for one kind of job. This one answers a single question for a small or medium business owner: is the growth engine actually working? It pulls sales trend by channel, funnel conversion, campaign return, best and worst performing products, and customer sentiment from whatever Rosa has connected, and it ends with the three growth actions worth taking this week.

In Claude Code, the plugin is installed like this:

```bash
claude plugin marketplace add anthropics/knowledge-work-plugins
claude plugin install small-business@knowledge-work-plugins
```